**The name set aside for skills synced from claude.ai**

Skills synced from your claude.ai account have a name reserved for them in Claude Code, so your own items can't use it. A skill folder, a frontmatter `name`, a saved workflow, or a file or subfolder in `.claude/commands/` that takes the reserved name is left unloaded. A skill or command that worked on a version earlier than v2.1.282 can therefore go missing on a newer one, because those earlier versions loaded them. The reserved name is `anthropic-skills`, along with every name that begins `anthropic-skills:`.